An IT manager preparing to brief in-house counsel on a document summarizer asks what she should find out about the information that flows into it.

The "Inputs and data" part of intake in the aia-generation skill, from Anthropic's ai-governance-legal plugin, sets out what Claude asks before drafting an AI impact assessment:

- What data does the AI take in?
- Does it take in personal data, and whose?
- Was the model trained on data from this company, or is it a foundation model with no company-specific training?
- Where does input data go, and does it leave the perimeter to a third-party model API?

The skill treats these as part of a conversation, not a form, so she can bring the answers and talk them through.